Relabeling an API key and deactivating it can happen in a single Claude Admin API request. A Python script supplies the `apikey_...` ID, the new name and the status `"inactive"`, then confirms the result from the `id`, `name` and `status` on the key that comes back. In the Python SDK, `client.organization.api_keys.update` performs both changes.

```python
client = anthropic.Anthropic()

key = client.organization.api_keys.update(
    "apikey_01Rj2N8SVvo6BePZj99NhmiT",
    status="inactive",
    name="Old build key",
)
print(f"{key.id}: {key.name} ({key.status})")
```